**Can I count on Claude Managed Agents being on my platform?**

*Q: My teammate says that wherever we can call Claude, we can also use Claude Managed Agents. I'm about to design our agent around it. Is she right?*

Don't rely on that assumption. Claude Managed Agents, currently in beta, may not be available on the platform you use, so confirm its availability there before you choose it.

The check applies in both situations where Managed Agents comes up. It is the default surface for building an agent, and it is an alternative to the Messages API for a large job that repeats one step across many items. In either case, if Managed Agents is not on your platform, it is not an option for that project. Verify this ahead of the design work.